**Q: Self-hosted Claude Managed Agents: where do model calls go, and how do I get it?**

In self-hosted Claude Managed Agents, launched November 12, 2026, you run the whole Managed Agents service on your own infrastructure and keep agents, sessions, and session history there. The server sends model requests to the provider that you choose. Anthropic is the default provider, so requests go to Anthropic unless you select a different one.

Access is by request. Contact your Anthropic account team to ask for it.